Two awkward emails reach a heating contractor: one asks something he must look up, and the other requests work he is not certified for. Anthropic's Small Business plugin covers both in its inbox-manager skill.

When a question can't be answered yet, Claude is told to say so in a holding reply, because an honest holding reply beats a confident wrong one:

```
Hi Ellen,
Need to check the unit specs before I answer that properly. Back to you
tomorrow.
Thanks, Ray
```

When declining, the reply is short and honest and refers the customer on when possible, since small markets remember both the no and the referral:

```
Hi Pete,
Commercial refrigeration isn't something we're certified for. Basin Cooling
handles it — ask for Teri.
Thanks, Ray
```